Fixing a pull request whose tests fail or whose lint checks report errors requires Claude to see what went wrong in continuous integration. Anthropic's roadmap for the Claude Code GitHub Action described a feature for exactly that purpose: Claude would examine CI failures and then update the PR to resolve them. In ROADMAP.md of anthropics/claude-code-action this entry is named "Ability to see GitHub Action CI results", and it is one of the two entries shown with strikethrough.